**Asking Claude many questions about the same documents**

Someone writing a research paper may come back to the same set of references with question after question. Uploading those files anew on every occasion uses up more of a Claude plan's messages than necessary. Adding them once to a place where they are cached lets repeated questions count less, although the first message after a long break counts the content in full because the cache has expired. The place to add them is a Claude project.